Tomás, a new hire at a travel agency, was told on his first morning that the company's AI assistant is already set up in Google Docs. He has an itinerary open and sees nothing on the screen that looks like an assistant. He asks a coworker where it is.

The assistant is Claude for Google Workspace, an add-on in beta for Google Docs, Sheets and Slides. Once it is installed, a user starts it from inside a file:

1. Open a file.
2. Choose Extensions.
3. Choose Claude.
4. Choose Open Claude.

These steps apply only after installation, which happens either through the Google Workspace Marketplace or through a deployment by a Google Workspace admin from the Google Admin console. At Tomás's agency that part is done, so the menu path is all he needs.